To find out which permissions a particular RBAC Role grants, a caller of the Claude API sends a GET request with that role's ID filled in for `{rbac_role_id}`:

```
GET /v1/organizations/rbac_roles/{rbac_role_id}/permissions
```

The API reference places this operation among its beta organization pages and describes it with the line "List the permissions an RBAC Role grants." Its name there is List RBAC Role Permissions.